A backend developer at a logistics company has used Claude Code for months and keeps wishing she could adjust a few of its habits to suit the way her team works. She wonders whether the tool itself can be changed, or whether she has to work around it.

Anthropic answered this in a changelog entry titled "You can now customize what Claude Code does with mods." The entry announces that mods are now available in Claude Code and that they let users change how it behaves. A mod is a small TypeScript function that runs before, after, or instead of something Claude Code does. To get one, she can ask Claude Code to write it, and Claude Code can install and hot reload it in her session. Mods ship inside plugins and are not sandboxed, so Anthropic advises installing them only from trusted sources.